**Q: Am I right that in the litigation-legal `/chronology` skill the provenance tags apply to more than the timeline rows? I thought I saw them on deadlines too.**

You are right. Anthropic's `/chronology` skill extends provenance tagging to every assertion about the law, as opposed to an assertion about what a document says. That reaches the Gaps section, the Key events section, the Theory tie lines, and any statement about limitations, a tolling event, a filing deadline, a discovery cutoff or a privilege determination. The skill's reasoning is that the timeline comes from documents, while these statements are legal analysis written from model knowledge unless sourced. Even a "key event" line counts as analysis and needs a tag when it characterizes a fact's legal significance.